The Code Review Plugin in Anthropic's claude-plugins-official repository has a default confidence threshold of 80, meaning that issues scored below 80 are left out of the review. The threshold is adjusted by modifying the command file at `commands/code-review.md`, which contains this line:

```markdown
Filter out any issues with a score less than 80.
```

To set another threshold, change `80` to the preferred value, which can be anywhere from 0 to 100.